Three limitations apply when free models process Zoom meeting data from RTMS: the models lack image support, their context is limited, and requests to them are rate limited. The free models in question are Gemma, Qwen and DeepSeek, accessed via OpenRouter. This list of three comes from the AI Integration Patterns guide in the RTMS skill of the Zoom plugin, a partner-built Claude plugin for planning, building and debugging Zoom integrations.